Easel is a mod built into Claude Code, and its job is to draw the charts that Claude Code displays in the terminal. Anthropic introduced it as new in a changelog entry on November 20, 2026. Two kinds of chart come from easel: those a user asks Claude Code for, and those shown under metrics results from Model Context Protocol (MCP) servers.